**Where do I download the Claude Desktop offline installer? We have Windows, Macs and a few Ubuntu boxes.**

Each platform and architecture has a fixed URL that serves the current offline installer for Claude Desktop on third-party (3P):

```
https://claude.ai/api/desktop/<platform>/<arch>/offline/latest/redirect
```

Fill in `<platform>/<arch>` as follows:

- Windows x64: `win32/x64` (`.msix`)
- Windows Arm: `win32/arm64` (`.msix`)
- macOS Apple silicon: `darwin/arm64` (`.dmg`)
- macOS Intel: `darwin/x64` (`.dmg`)
- Ubuntu x64, beta: `linux/x64` (`.deb`)
- Ubuntu Arm, beta: `linux/arm64` (`.deb`)

An Apple silicon Mac, for example, uses `https://claude.ai/api/desktop/darwin/arm64/offline/latest/redirect`. Download from a connected machine, and on Linux get and check the package's signature too. In a script, swap `claude.ai` for `api.anthropic.com`, since `claude.ai` can answer scripts with HTTP 403.